**Getting a clean `"continuous"` state at the start of a session**

A new session of the long-horizon coding agent demo begins with `desired_state: "continuous"` as long as no state file exists, because `claude_code.py` then writes a new one at startup. The fix applied for leftover state relies on this: both possible locations of `agent_state.json` are removed with `unlink()` ahead of the background thread, and resumed sessions are skipped. In the archived repository anthropics/riv2025-long-horizon-coding-agent-demo, the code sits in `bedrock_entrypoint.py`:

```python
if not resume_session:
    for stale_path in [
        AGENT_RUNTIME_DIR / "generated-app" / "agent_state.json",
        AGENT_RUNTIME_DIR / "agent_state.json",
    ]:
        if stale_path.exists():
            stale_path.unlink()
            print(f"🧹 Removed stale agent_state.json at {stale_path}")
```